**Activity, copies and readers under Enterprise Frontier Safeguards**

Getting access to Enterprise Frontier Safeguards (EFS), a beta feature of Claude Models on Google Cloud (Anthropic managed), affects two kinds of stored information, and each follows its own boundaries.

The first is organization activity. The Compliance API turns on and begins recording it when the EFS terms are accepted. Its reach follows the Verification Portal profile: the accepting organization gets it, so does any other eligible organization linked to that profile, and one linked at a later date can get it as well. Its reach doesn't follow the parent relationship. When a Claude Console organization has a parent organization, the Compliance API spreads neither up to the parent nor across to the parent's other organizations. Inside a Claude Console organization that has EFS, you can't turn it off yourself.

The second is request content. Workspaces configured to retain data may keep copies of API requests and responses, whether the storage is managed by Anthropic or is your own bucket, and those copies outlast later changes to settings. That a copy exists doesn't mean your team can open it. Reading requires either a connected **Safety Case and Transcript storage** or a flag from Anthropic that marks the copy for your review.

Accepting the terms also hands the Organization Admin a new option, which is to turn off Anthropic Human Review. Using it on a workspace turns on Access Transparency for that workspace. Access Transparency records Anthropic personnel access to the data that it covers and can't be turned off afterward.